A translation bureau wants a spare key in case its main terminology-service key fails. The developer stores the spare with the same two hosts, listed in reverse order, and receives `409`.

Order doesn't make a difference. In one Bundle, the Claude Tag API (beta, Claude Enterprise organizations only) returns `409` when an added or updated credential has exactly the same hosts and path prefixes as another credential that isn't read-only. It also returns `409` when the credential covers a host that a read-only credential covers, whatever their paths. Read-only credentials are ones that this API can read but not change.

Tweaking the paths could get the spare accepted, since other overlaps are allowed. It wouldn't give the developer control, though. When several credentials match, Claude Tag sends the one that comes first in the order of precedence, and you can't choose among those at the same level.